**I see a string beginning with `slws_` in my Terraform output for Bundle Targets. What is it?**

That prefix marks a Slack workspace identifier. In the `anthropic_beta_claude_tag_bundle_targets` data source of the Anthropic Terraform provider (`anthropics/anthropic`, public beta), it appears in `slack_workspace_id`, a read-only String that identifies the Slack workspace the Bundle is attached to. The attribute belongs to each entry in `items`, the list of Bundle Targets, which record where a Bundle is attached. Its channel counterpart is `slack_channel_id`, whose values start with `slch_`, so `slws_` points to a workspace and `slch_` to a channel.